**An `allow` result that turns into a deny**

The message `MCP tool requires user interaction; not supported via --permission-prompt-tool` appears in non-interactive Claude Code runs. It means the prompt tool answered `allow`, and Claude Code denied the call anyway. The cause is on the Model Context Protocol (MCP) server: the tool's `tools/list` entry sets `anthropic/requiresUserInteraction` to `true` under `_meta`. A person must see the permission prompt for a tool marked that way, so an approval that comes from the tool named by `--permission-prompt-tool` is not accepted.